Managing feature flags and their targeting is one of the things an AI agent can do on the CloudBees Unify DevSecOps platform. Flag configuration appears in two tool names, `flag_configuration_get` and `flag_configuration_conditions_set`. Target groups appear in `flag_serve_to_target_group` and `flag_target_groups_add`, and approval requests in `flag_approval_requests_list`. These tools belong to the CloudBees Unify MCP Server, the connector listed on the Claude marketplace.